Scope matters when you authorize Anthropic for Claude's customer-managed encryption keys (CMEK) in the Azure portal: the assignment goes on the individual key rather than on the Azure Key Vault that contains it. Open the key from the vault's **Keys** list first. You will choose **Key Vault Crypto Service Encryption User** as the role, search for and select `anthropic-cmek-client-us` as the member, and confirm with **Review + assign**. The whole flow begins on the key's **Access control (IAM)** tab with **Add > Add role assignment**.